Option A in the respond mode of the takedown skill (Anthropic's claude-for-legal ip-legal plugin, `/ip-legal:takedown --respond`) is to comply with a received DMCA takedown and let it stand. The skill says it fits when the sender is right or the fight isn't worth it. Its tradeoff is that the content stays down, which may affect SEO, accounts with strikes policies, and the livelihood of creators. The next step is to log the event, confirm there are no counter-notice deadline issues, and move on.